**Q: Our associates always miss small layout stuff before a pitch goes out. Which formatting problems does the ib-check-deck skill look for on each slide?**

The visual and formatting QC (quality control) step covers this. In `ib-check-deck`, a skill in the Pitch Agent plugin of Anthropic's anthropics/financial-services repository, Claude runs standard visual verification checks slide by slide. It looks for charts with no source citation, missing axis labels and typography inconsistencies. Number formatting drift is another target, such as 1,000 in one place and 1K in another within the same deck. Date format drift is checked as well, along with gaps in footnotes and disclaimers. This is the fourth of the skill's four review dimensions.